**Q: I installed Claude Code with Homebrew, and it keeps telling me which upgrade command to run. Can it just run the command itself?**

It can. Set the environment variable `CLAUDE_CODE_PACKAGE_MANAGER_AUTO_UPDATE` to `1`, and Claude Code runs your package manager's upgrade command in the background when a new version is available. Putting it in `~/.claude/settings.json` applies it every time `claude` runs:

```json
{
  "env": {
    "CLAUDE_CODE_PACKAGE_MANAGER_AUTO_UPDATE": "1"
  }
}
```

The variable covers two installation types: Homebrew and WinGet. If Claude Code was installed through any other package manager, it continues to show the upgrade command without running it, and you run the command yourself.